**If I pick the wrong usage type while verifying a cloud account link with Anthropic, can I just edit it in settings afterward?**

Don't count on it, because changing that answer later might require Anthropic support. The question can come up when you link an AWS account or Google Cloud project so that user profile IDs (one per end customer) work on Amazon Bedrock or Claude Models on Google Cloud (Google managed). After the IAM steps, the person who started the link returns to Anthropic's Verification Portal to complete the verification, and the portal might ask what the account or project is used for. If it serves end customers, they select **Customer use**.